Priya is building a support agent with the Claude Agent SDK and connects it to a ticketing service's MCP server. MCP, the Model Context Protocol, is an open standard for connecting AI agents to external tools and data. She starts a run and waits for a login window to appear so she can click "Allow", but no window ever opens.

Nothing is broken. The MCP specification supports OAuth 2.1 for authorization, but the Claude Agent SDK doesn't open a browser and doesn't run an interactive OAuth flow for MCP servers. Priya's own application has to complete the OAuth flow. It then passes the resulting access token to the server through the `headers` field of the server's configuration, as an `Authorization` header with the value `Bearer` followed by the token.